When a Safety Case (a potential policy violation sent for your review) remains open a day after your team answered it from storage, find out why it stays open. In the Enterprise Frontier Safeguards beta, an invalid file doesn't count, so check it against the rules for a valid file. The location matters too. In the bucket holding your Safety Cases, Google Cloud Storage set up with the Claude Console's Terraform file expects `<organization ID>/review-responses/<case_id>.json`, while Amazon S3 expects `review-responses/<case_id>.json`. The file written there is the response file.